**Why a bot comments on a first pull request to terraform-provider-anthropic**

A developer opening their first pull request against anthropics/terraform-provider-anthropic will get a prompt from a bot, and replying to that bot's comment is how they sign. What they are signing is Anthropic's Contributor License Agreement, or CLA. No contribution to the Anthropic Terraform provider can be accepted until that signature is in place. Because it is a one-time requirement for each contributor, later pull requests from the same person do not call for another signature.